`history.md` and `chronology.md` are two per-matter files that the /chronology skill keeps intentionally separate in its in-house `--matter` mode. The skill belongs to the litigation-legal plugin in Anthropic's anthropics/claude-for-legal repository. It defines `history.md` as counsel's running log, holding decisions, updates, procedural milestones and internal strategy notes. It defines `chronology.md` as the advocacy-facing timeline of facts. In the skill's words, "They overlap but don't merge."